**`zoomSdk.config()` and event registration in the Zoom Apps SDK**

`zoomSdk.config()` is the call that must succeed before a Zoom app registers any event listener. The Zoom Apps SDK events reference, part of the zoom-apps-sdk skill in the partner-built Zoom plugin (anthropics/knowledge-work-plugins repository on GitHub), marks this rule as important. It adds a second condition: every event the app listens for must be listed in the `capabilities` array passed to `config()`.

```javascript
await zoomSdk.config({
  capabilities: ['onMeeting', 'onParticipantChange', 'onAuthorized', ...],
  version: '0.16'
});

zoomSdk.addEventListener('onMeeting', (event) => {
  console.log('Meeting event:', event);
});
```